The night before an investment committee meeting, a vice president spots a debt figure in a deal workbook and asks where it came from and whether the statements agree with each other.

The datapack-builder skill in Anthropic's Investment Banking plugin addresses this with a data accuracy standard labeled "Zero Tolerance for Errors." It tells Claude to:

- trace every number to its source document with a page reference
- use formula-based calculations exclusively, with no hardcoded values
- cross-check subtotals and totals for internal consistency
- verify that the balance sheet balances: Assets = Liabilities + Equity
- confirm that cash flow ties to balance sheet changes

Under this standard, the debt figure should carry a page reference he can check. Data accuracy is one of the skill's critical success factors, and the skill states that failure on any of them makes the deliverable unusable.